Deleting assets is the action that the Zoom plugin's `rtms` skill (anthropics/knowledge-work-plugins) calls for when a Zoom RTMS stream is revoked; its description is "Stream revoked (delete assets!)". A revoked stream has a different code from a canceled one, which is stop reason 7, `STOP_BC_STREAM_CANCELED`. Revocation is stop reason 8 in the `RTMS_STOP_REASON` enum, under the name `STOP_BC_STREAM_REVOKED`.